A travel startup's developer, Mateo, notices that his trip-planning agent consumes far more tokens when it looks things up online than when it answers from the conversation alone, and its answers sometimes get worse. He asks why.

Anthropic explained the cause when it introduced dynamic filtering for its web search and web fetch tools in February 2026. Web search is highly token-intensive. An agent using basic web search tools has to make a query, pull the search results into context, fetch full HTML files from multiple websites, and reason over all of it before responding. Each of those steps adds text for the model to process. According to Anthropic, the context pulled in from search is often irrelevant, and this degrades the quality of the response. Mateo's two symptoms, high token use and weaker answers, match this pattern of loading whole pages to find small pieces.